Engineering application, counter-phenomenon and quantification are three of the above-level extension types defined in the science reference of Anthropic's `k12-lesson-differentiation` skill. An engineering application has students design a solution using the science concept. A counter-phenomenon or anomalous case presents a situation where the phenomenon behaves differently, which requires generalization. Quantification, for grades 3+, connects the qualitative explanation to a mathematical relationship.